A music-licensing marketplace is opening its AWS account to a load-testing crew for two weeks. The crew needs broad access to exercise the agents, but the places where the agents' logins are kept must stay exactly as they are.

Claude Platform on AWS keeps such credentials in vaults, and shutting every write route under `/v1/vaults` takes an IAM deny on four actions:

```text
aws-external-anthropic:CreateVault
aws-external-anthropic:UpdateVault
aws-external-anthropic:ArchiveVault
aws-external-anthropic:DeleteVault
```

`CreateVault` guards `POST /v1/vaults`, `ArchiveVault` guards `POST /v1/vaults/{id}/archive`, and `DeleteVault` guards `DELETE /v1/vaults/{id}`. `UpdateVault` guards `POST /v1/vaults/{id}` and also every create, update, archive or delete of an individual credential. Leaving `UpdateVault` off the list would let the crew change the credentials inside existing vaults.